# Handoff memo to the owner of an MCP gateway

Our self-hosted Claude Managed Agents server will soon send your gateway agent identity tokens. Each is a short-lived JWT that names the calling agent. Your side needs to accept an agent's tokens before that agent starts sending them, or its calls can fail.

**Keys.** Fetch our key set from `<issuer>/.well-known/jwks.json`. If we tell you that our server sets `jwks_uri`, use that URL instead. Pick the key whose ID matches `kid` in the token's header, and refuse any token whose signature doesn't verify under it. With an RSA key, expect `RS256`.

**Claims.** Also check `iss`, `aud`, `exp`, `iat`, `token_use` (`agent`) and the header's `typ` (`agent+jwt`).

**Rules per agent.** A valid signature isn't enough, because the author of any agent on our server can ask for a token for your audience. Require a rule that allows the `agent_id` claim, which is the agent's ID in the API. Subagents need rules for their own IDs.

**Rules per caller.** The `actor_sub` claim, which can name the caller that created the session, may be absent. Examples are tool listings, subagent calls, and every token of a session created by the server API key. Where a rule depends on the caller, refuse a tool call that lacks it.

**Acceptance test.** We will send you valid and invalid tokens with this command, using an agent ID that you allow and a settings file made for the test:

```bash
./cma-server check-gateway -config check-gateway.yaml -agent agent_011CYm1BLqPXpQRk5khsSXrs \
  -url https://mcp-gateway.example.com/tickets
```

It prints your gateway's answer to each request, one line apiece. Success is a line beginning `check-gateway: PASS` with exit code `0`. A failure exits with `1` and explains itself on a line beginning `check-gateway:`.